# Permissions review: the runners' cloud identity behind a self-hosted Agent Proxy

A team running Claude Code's self-hosted Agent Proxy (public beta) proposed rights for the cloud identity of its runners, the VMs that host sessions. An orchestrator starts those runners on demand in the same cloud project. Sessions can use the runners' identity, so it must give them no route to the machines, disks, snapshots, VM images, or secrets of the proxy, other runners, or the orchestrator. The same test applies to the proxy's cloud identity and to credentials in Claude Tag bundles or the secrets file.

**"Delete any VM in the project, for cleanup."** Rejected. A runner whose start script deletes its VM may delete only that VM. If the cloud can't enforce this, delete finished VMs from outside the runner. Creating or changing VMs is also excluded.

**"Read snapshots and run commands on VMs."** Rejected. In projects or accounts hosting the proxy, a runner, or the orchestrator, session identities may not run commands on VMs, deploy code, or read or copy disks, snapshots, or VM images.

**"Read every entry in the secret manager."** Narrowed to the secret each runner starts with. Other secrets that the proxy, runners, or orchestrator use stay unreadable, apart from the proxy reading its own.

**"Share one identity with the orchestrator."** Rejected. The orchestrator needs an identity that sessions can't use.

**"Impersonate the proxy VM's identity."** Rejected. Session identities may not assume, impersonate, run workloads as, or create credentials for the identities of the proxy's VM or the orchestrator.

**"Assign roles in the project."** Rejected. Session identities may not grant anyone these rights, or any role or permission in the projects, accounts, clusters, and secret managers involved.